**Fast mode as a fourth axis**

Fast mode is a paid latency lever on Claude Platform. In a measured latency search, which compares setups on an eval, it joins model, effort and thinking as a fourth axis in three cases: the cost limit per task admits it, the user asked what it buys, or it is paired with savings, such as a smaller model, that could keep total cost per task within the limit. Otherwise the options table lists it as "not tried: above your cost limit", with its price.